**Comparison: automations and multi-agent orchestration in Niteshift**

Niteshift, a cloud agent platform powered by Claude, lists two capabilities for handing work to coding agents. One is the automation of routine work, and the other is multi-agent orchestration. The table sets out how Niteshift describes each.

| | Automate Routine Work | Multi Agent Orchestration |
|---|---|---|
| What the team provides | Automations, set up once | A goal for the agents to reach |
| Kind of work named | Bug fixes, feature requests, performance optimizations | Scaled experimentation or sub-agent delegation |
| Stated result | Routine work is removed from the engineering backlog | Agents spin up multiple dev environments |

The two differ first in their starting point. An automation is something a team configures a single time, and Niteshift says it then takes routine items such as bug fixes off the backlog. Orchestration starts from an objective: the user states a goal, and the agents create several dev environments, either to run experiments at scale or to support delegating work to sub-agents.

One claim from Niteshift is not tied to either capability, because it is made about every change on the platform. The company says each change is grounded in a fully verifiable system, and that this is what lets a team merge with confidence. In its description, a verified change includes passing CI checks, a video walkthrough and a live preview, which together are meant to let people trust the changes their agents made.